Amara uses a pale terminal background. When she types `ultrathink` in the Claude Code prompt, the word turns multicolored, and the yellow part washes out so badly that a letter seems to vanish.

Claude Code renders `ultrathink` in the prompt input with a seven-color rainbow gradient when the word can raise a turn's effort. Those colors are adjustable in a custom theme, a JSON file in `~/.claude/themes/`. The token names follow two patterns, `rainbow_<color>` and `rainbow_<color>_shimmer`, where `<color>` is `red`, `orange`, `yellow`, `green`, `blue`, `indigo`, or `violet`. Amara darkens only the yellow pair:

```json
{
  "name": "Paper",
  "base": "light",
  "overrides": {
    "rainbow_yellow": "#a16207",
    "rainbow_yellow_shimmer": "#ca8a04"
  }
}
```

The other six colors fall through to the `light` preset. She selects Paper with `/theme`.